# Briefing: review and sign-off in the post-parity burndown

**Subject.** Anthropic's Claude Code Migration Kit includes a prompt, `prompts/06-post-parity.md`, for clearing the `BUG(port)`, `TODO(port)` and `PERF(port)` markers that a finished language port leaves behind. This briefing covers how the resulting changes are reviewed and who approves them.

**What the user supplies.** The prompt has two placeholders. One is `[target tree]`, the code to be searched for markers. The other is `[reviewer model]`, whose value was settled earlier, in the Model plan signed off at the feasibility gate.

**Who reviews.** Reviewers run on `[reviewer model]`, as the Model plan specifies. Letting them inherit the session's default model is a deviation, and the prompt instructs Claude to log it.

**What a fix must show.** A marker classed as "fix now" gets a flagged change of its own, so no change covers two markers. Each change re-runs the parity referee (the parity check) and demonstrates that nothing behaves differently apart from the marked defect. The prompt's wording on a wider effect is that "a fix that moves any other output is two changes, and a failed review."

**What the user sees.** Claude stops and presents the classification table, which sorts each marker into "fix now" or "document and close", together with the parity results for every fix.

**Who approves.** The decision belongs to the user. The prompt, written in the user's voice, says "nothing merges until I sign off."